**Q: A teammate turns off Claude Code's approval prompts with a flag. Fine to do that on my everyday laptop setup?**

Anthropic advises against it unless the environment is isolated. The flag is `--dangerously-skip-permissions`, and some developers do use it to bypass Claude Code's permission checks, which by default ask for approval on every file write and bash command. Anthropic's warning is direct: skipping permissions can result in dangerous and destructive outcomes, and it should not be used outside of isolated environments. If your everyday setup isn't isolated, the warning applies to it. Anthropic offers auto mode in Claude Code as a safer long-running alternative to that flag, though it recommends isolated environments for auto mode as well.